# Sites and Users Compared: Settings and Caller ID in the Zoom Phone API

Zoom Phone sites and Zoom Phone users have parallel paths for settings and caller ID, according to the endpoint inventory (`skills/rest-api/references/phone.md`) in the partner-built Zoom plugin of anthropics/knowledge-work-plugins. The two sides match for caller ID and differ for settings.

**Customized outbound caller ID numbers.** Both resources end in `/outbound_caller_id/customized_numbers`, prefixed by `/phone/sites/{siteId}` or `/phone/users/{userId}`, and both take the same three methods.

| Method | Site operation ID | User operation ID |
|---|---|---|
| GET | `listSiteCustomizeOutboundCallerNumbers` | `listUserCustomizeOutboundCallerNumbers` |
| POST | `addSiteOutboundCallerNumbers` | `addUserOutboundCallerNumbers` |
| DELETE | `deleteSiteOutboundCallerNumbers` | `deleteUserOutboundCallerNumbers` |

**Settings by type.** At `/phone/sites/{siteId}/settings/{settingType}` the target is an individual site setting. At `/phone/users/{userId}/settings/{settingType}` the target is a user's shared access setting, and the inventory lists no `GET` there.

| Method | Site operation ID | User operation ID |
|---|---|---|
| GET | `getSiteSettingForType` | not listed |
| POST | `addSiteSetting` | `addUserSetting` |
| PATCH | `updateSiteSetting` | `updateUserSetting` |
| DELETE | `deleteSiteSetting` | `deleteUserSetting` |

**Further user resources.** A user also has profile settings at the shorter path `/phone/users/{userId}/settings`, read with `GET` (`phoneUserSettings`) and changed with `PATCH` (`updateUserSettings`). That plural name differs by one letter from `updateUserSetting`, the shared access operation. The profile itself takes `GET` and `PATCH` on `/phone/users/{userId}` (`phoneUser`, `updateUserProfile`), and policies take the same pair on `/phone/users/{userId}/policies/{policyType}` (`GetUserPolicyDetails`, `updateUserPolicy`).